**Organizing commands into folders without a clash**

`commands/frontend/lint.md` and `commands/backend/lint.md` can normally ship in one plugin, because each command's name includes the subfolder it lives in. Agents in subfolders of `agents/` are named the same way. The subfolder is not added when the plugin manifest names that file or subfolder directly, and the two files could then collide. This matters because the Claude Enterprise Plugins API refuses an upload in which two commands, two agents or two skills have the same name.